Tomas keeps a hand-written set of Git instructions named `git-workflow` on his laptop's disk, and his agent application loads it as a skill. He maintains that application himself. After he connects a vendor's Model Context Protocol (MCP) server that offers a skill with the same name, the agent starts following the vendor's version without telling him.

The MCP Skills Extension (SEP-2640, created 2026-04-23, Final status) forbids this. A skill served over MCP MUST NOT silently shadow, or be silently substituted for, a same-named skill from any other origin, whether another server or the host's own filesystem skills.

The host, meaning the application that loads skills for the model, MUST resolve colliding names within a per-origin namespace and identify servers by a host-assigned label. Tomas has his application assign the vendor's server a label and resolve `git-workflow` separately for that server and for his disk.